**I left `Agent` out of `allowed_tools`, but Claude still used it**

*I assumed a case's `allowed_tools` field in my Claude Code plugin evals was the complete list of what Claude could call. I removed `Agent` from it, yet Claude called it anyway. Is that a bug?*

No, that is expected. In `claude plugin eval`, omitting `Agent` from a case's `allowed_tools` does not stop Claude from calling it. To actually remove the tool, name it explicitly in one of two places:

- **For one case:** list `Agent` in that case's `disallowed_tools` field.
- **For every case in the run:** pass it to `--disallow-tools`.

```bash
claude plugin eval . --disallow-tools Agent
```

Both methods require Claude Code v2.1.299 or later, which you can check with `claude --version`.